Code execution, the Anthropic-provided tool that a Claude Platform research agent uses next to web search, runs server-side. The application therefore has no client-side sandbox to manage. Within the agent's work, code execution typically comes second: Claude searches, then runs code on what the search produced. A further search is optional and happens if that first pass surfaced a gap. The order of search, code and possibly another search is the typical flow for the pairing.